Olu, an integrations engineer at a furniture retailer, wants Claude to query a supplier's stock service. The hostname is spelled correctly and the token is fresh, yet his request to store the token fails with status 400.

His call goes to Create Bundle Credential, a beta Claude Tag endpoint (`POST /v1/organizations/claude_tag/bundles/{bundle_id}/credentials`) that adds a secret to a Bundle so that sessions using the Bundle can reach the listed hosts. The response's `error.details.error_code` is `credential_host_restricted`. Claude Tag returns this code when the organization has a network rule that affects a host in the request, either by blocking requests to that host or by requiring approval for them. The cause is therefore his own organization's rule and not the token. Olu's next step is to look at the network rule that covers the supplier's host.